**`accumulate_managed_agents_event` (Python SDK)**

`accumulate_managed_agents_event`, imported from `anthropic.lib.sessions`, folds Claude Managed Agents streaming events into a single snapshot. It takes the current snapshot plus an `event_start`, `event_delta` or buffered event such as `agent.message`, and returns the new snapshot, swapping out the preview once the buffered record arrives. Each stream connection should have its own accumulator. The example reads the session-level stream of an existing `session` under the beta header.

```python
from anthropic.lib.sessions import accumulate_managed_agents_event

snapshot = None
with client.beta.sessions.events.stream(
    session.id, event_deltas=["agent.message"], betas=["managed-agents-2026-04-01"]
) as stream:
    for ev in stream:
        if ev.type in ("event_start", "event_delta", "agent.message"):
            snapshot = accumulate_managed_agents_event(snapshot, ev)
        elif ev.type in ("session.status_idle", "session.status_terminated"):
            break
```